An interval in which an organization made no Messages API usage is not skipped by the Claude API's legacy usage report at `GET /v1/organizations/usage_report/messages`: its time bucket still appears, and its `results` list is empty. A bucket covers the span from its RFC 3339 `starting_at`, which is inclusive, up to its `ending_at`, which is exclusive. The response has one bucket per `bucket_width` interval and no more than `limit` per page, ordered from the oldest, in the array named `data`.

```json
{
  "data": [
    {
      "ending_at": "2025-08-02T00:00:00Z",
      "results": [],
      "starting_at": "2025-08-01T00:00:00Z"
    }
  ],
  "has_more": false,
  "next_page": null
}
```